A data engineer wanted Claude skill usage for the marketing department, guessed at a department dimension in her query, and got a 400 response. The Claude API's beta endpoint `GET /v1/organizations/analytics/skills` returns 400 for any unsupported `filter[]` dimension. `filter[]` takes `dimension:value` entries, and this endpoint supports five dimensions: `product`, `rbac_group_id`, `share_status`, `skill_name` and `user_id`.

If the marketing staff belong to an RBAC (role-based access control) group, she can filter on that group's id instead:

```
GET /v1/organizations/analytics/skills?date=2026-02-18&filter[]=rbac_group_id:{id}
```

Otherwise she can repeat `user_id` entries, which combine as OR within that dimension, up to 100 entries in total. Her organization must be on a Claude Enterprise plan, and her API key needs the `read:analytics` scope.